# How to add Linear to Claude Tag

These steps are for an admin who wants to connect Claude Tag to Linear. The work begins in Linear and ends in the organization settings on claude.ai.

1. **Create the key in Linear.** Use a dedicated Linear seat for Claude, not your own account, and create a personal API key from it. Claude's activity then appears under that seat in Linear's audit log. Scope the key to specific Linear teams as you create it. Linear's guide is at https://linear.app/developers/graphql#personal-api-keys.
2. **Check the prefix.** The key begins with `lin_api_`.
3. **Open the connector list.** Go to **Organization settings > Claude Tag > Claude's connectors**, click **Add**, and choose **Linear**.
4. **Complete the connect form.** It has two fields:

   | Field | What goes in it |
   | :- | :- |
   | Claude's API key | The key you created in Linear |
   | Allowed websites | `api.linear.app`, which is preset |

5. **Include the plugin.** The Linear plugin tells Claude how to call the API. When the form offers to include it, keep that box selected. When it doesn't, add the plugin on the **Skills and plugins** tab of the Claude Tag settings.
6. **Save.** Click **Connect**. The first credential added for a service from the **Claude's connectors** tab turns on in every workspace and channel at that moment, so settle any narrower reach beforehand.